`poll_status`, the read-only attribute of the Anthropic Terraform provider's `anthropic_federation_issuer` resource that reports on Anthropic's JWKS polling, contains three nested fields. `consecutive_failures` is a number counting consecutive fetch failures since the last success. `last_fetched_at` is a string giving when the last successful fetch completed. `next_poll_at` is a string giving when the next fetch is scheduled, and it is null if polling is paused.